Platform availability is the first thing to check when writing Claude code for Amazon Bedrock, Google Cloud Vertex AI, Microsoft Foundry or Claude Platform on AWS. Each feature that the code depends on needs to be confirmed for the target platform before it is used. If the platform doesn't support a feature, two routes remain: call the first-party Claude API for it, or solve the problem with a different approach. An application on Vertex AI that needs the server-side web fetch tool faces this choice, since Vertex AI doesn't support it.